After a cron-scheduled deployment exists in the Claude Managed Agents beta, a developer may want to edit it, suspend it, resume it, end it or fire it by hand. All five actions use the HTTP method `POST`, the edit included, and all put the deployment's `depl_` ID in the path. Suspending, resuming, ending and firing append `/pause`, `/unpause`, `/archive` and `/run` respectively. Editing the configuration appends nothing: it is `POST /v1/deployments/{deployment_id}`, named UpdateDeployment. The deployment itself was created earlier with `POST /v1/deployments`.